A golf resort's developer pasted the in-cluster address `http://teetimes-mcp.internal:8080` into a request to Claude and got nowhere. The resort runs an MCP tunnel on Claude Platform (research preview), installed with the Anthropic Helm chart, and Claude reaches tunneled servers at a different kind of address: `https://<route>.<your-tunnel-domain>/<path>`.

The `<route>` part, the subdomain, is a key under `gateway.config.routes` in `values.yaml`:

```yaml
gateway:
  config:
    routes:
      teetimes: http://teetimes-mcp.internal:8080
```

Here the host becomes `teetimes.<your-tunnel-domain>`. The `<path>` part does not come from the route key; it is whichever path the upstream MCP server itself serves at. Anthropic's sample MCP server shows both pieces together: its route is `echo: http://hello-mcp:9000`, it serves at `/mcp`, and so its URL is `https://echo.<your-tunnel-domain>/mcp`. The finished URL goes into a Managed Agent session or a Messages API request.